A trivia bot in a group chat wants players to identify themselves with their Claude account. The redirect can't come back to the chat, so the developer considers asking players to paste the final URL, or sending each one a personal link to a login page.

Sign in with Claude (beta) forbids both for apps that wait on a sign-in result, whether the app handles the callback directly or opens the developer's own login page:

- Never accept a pasted callback URL, or a code taken from the callback.
- Don't start a sign-in where the callback can't reach the device that began it. A chatbot is such a place.
- Don't start one on a page that recognizes the chatbot's or app's user through something forwardable, such as a token in the URL or a code the bot handed out.